Whether a field is required or optional in a structured outputs schema built by the Claude PHP SDK follows from how its PHP 8 property type is declared. A plain declaration such as `public int $age;` gives a required field, as does any other property that can't be null. To make a field optional, prefix its type with a question mark, as in `public ?int $age;`, which is PHP's nullable `?type` form.